An observability engineer opened her usage dashboard and found the coding panel flat at zero, while the panels for other desktop activity looked normal. Her company's third-party deployment of Claude Desktop sent telemetry to its own collector and had a custom `service.name` in `otlpResourceAttributes`.

Claude Desktop v6.28899.2 (2026-11-19) explained the gap. From that release, a `service.name` set in `otlpResourceAttributes` replaced `claude-code-desktop` in what Code sessions sent to the collector. Dashboards that filtered on the old name stopped matching.

She needed to point the Code filter at the `service.name` value her organization had set. The other panels required no edit, because Cowork and Chat still sent `cowork`.